**The `-addext` options of the tlsTerminate test fixture CA**

The tlsTerminate test fixture CA, the test-only certificate authority in the anthropics/sandbox-runtime repository, is created by an `openssl req` command that carries three extension options:

```sh
  -addext 'basicConstraints=critical,CA:TRUE' \
  -addext 'keyUsage=critical,keyCertSign,cRLSign' \
  -addext 'subjectKeyIdentifier=hash'
```

With these lines, `ca.crt` becomes a v3 certificate that has basicConstraints and a subject key identifier (SKI). Their purpose is to let the `openssl verify -x509_strict` test in `mitm-leaf.test.ts` accept the certificate as an issuer.